A language tutor has an idea for a chat-based practice partner for his students. He has no developer, and he assumes that getting from idea to launch will take weeks.

Theo Goldberg, Partnerships Lead at Bubble, claimed a much shorter timeline in the Claude customer case study on that no-code app development platform. He said: "A Bubble user can connect to the Anthropic API, design a full conversational UI, and ship a Claude-powered product in hours rather than weeks." His sentence names three steps: connect to the Anthropic API, design the conversational user interface that people will chat through, and ship the product. The time frame is Goldberg's own statement, not a measured result. He added that "The compound effect across six million builders is what excites us most."